**We've always split our Claude Managed Agents workloads by workspace, one scoped credential each. Does that pattern carry over unchanged when we move to Claude Models on Google Cloud (Anthropic managed)?**

It does not. Your pattern is the general recommendation for Managed Agents (beta): put workloads with different trust levels in separate workspaces and limit each workload to one, using a Workload Identity Federation rule enabled only in that workspace where you can, otherwise an API key scoped to it. Access to several workspaces lets a workload act in any of them.

On Claude Models on Google Cloud (Anthropic managed), Google Cloud IAM controls access, and an IAM role spans all workspaces in a project. The separation there has to be made with separate Google Cloud projects, for vaults as well as workloads.